Claude Code can refuse every API provider and fail to start on a machine because of one unreadable value in the managed settings that the organization deployed. The key behind this behavior is `allowedProviders`: Claude Code reads a wholly invalid value as an allowlist with nothing in it, and that lasts until an administrator repairs the value. One unrecognized provider name among valid ones is handled differently. That name alone is dropped and reported, and the other providers in the list stay enforced.